On a laptop, a PHP sermon-outline helper showed Claude's events one after another. On the staging server, the same `foreach` loop over `createStream` stays silent and then yields everything together at the end. The code is identical, but staging has a different HTTP library installed.

That difference explains the symptom. The Anthropic PHP SDK sends requests through PSR-18, the PHP standard interface for HTTP clients, and discovers whichever PSR-18 client is installed. Streaming needs a client that hands over the response body piece by piece. A buffering client holds the body until the response completes, so the loop receives every event at once.

Guzzle avoids the problem: when it is the discovered PSR-18 client, the SDK configures it for streaming automatically. The developer can install Guzzle on staging, or supply another streaming-capable PSR-18 client through the `streamingTransporter` request option.